# Worked Example: Delete File on Google Cloud and on Microsoft Foundry

An engineer maintains two deployments, one on Google Cloud (Anthropic managed) and one on Microsoft Foundry, and writes a deletion command for each. Both commands call Delete File, the Files API endpoint in the Claude API's beta reference, with `FILE_ID` set to the ID of a File in that deployment.

For Google Cloud, she builds the URL from her project, the location `global` and her workspace ID, followed by `/invoke/v1/files/` and the file's ID. The bearer token is the output of a gcloud command that the shell runs inline:

```bash
curl https://claude.googleapis.com/v1/projects/$ANTHROPIC_GOOGLE_CLOUD_PROJECT/locations/global/workspaces/$ANTHROPIC_GOOGLE_CLOUD_WORKSPACE_ID/invoke/v1/files/$FILE_ID \
    -X DELETE \
    -H 'anthropic-version: 2026-10-21' \
    -H "Authorization: Bearer $(gcloud auth application-default print-access-token)"
```

The Microsoft Foundry command is built differently. Her resource name opens the host, the path begins with `/anthropic`, and an `api-key` header carries the credential in place of an `Authorization` header:

```bash
curl https://$ANTHROPIC_FOUNDRY_RESOURCE.services.ai.azure.com/anthropic/v1/files/$FILE_ID \
    -X DELETE \
    -H 'anthropic-version: 2026-10-21' \
    -H "api-key: $ANTHROPIC_FOUNDRY_API_KEY"
```

Finally, she plans for failures. Delete File names four error codes of its own: `organization_on_hold`, `cmek_key_network_blocked`, `cmek_key_disabled` and `claude_code_key_creator_not_member`. Each is paired with HTTP status 400 and appears as the value of `error.details.error_code` in the response body. She adds one more case for the general HTTP errors, which any method can return on top of the codes specific to it.